An average reduction of 14% in output token consumption among early users, and a reduction of up to 70% at most, were the two numbers Anthropic reported on March 13, 2025 for a new way of having Claude 3.7 Sonnet call tools. The 70% figure was the stated upper bound, while 14% reflected what early users saw on average. Anthropic called this capability token-efficient tool use.